An automation developer, Chidi, wants file reads in his Python agent to go through without any approval step, while every other action still gets a permission decision. The `allowed_tools` option of `ClaudeAgentOptions` in the Claude Agent SDK for Python does this, because it is a permission allowlist.

```python
from claude_agent_sdk import ClaudeAgentOptions

options = ClaudeAgentOptions(allowed_tools=["Read"])
```

A tool on the list, here Read, is auto-approved. Tools that are not on the list, such as Write, Edit and Bash, remain available to Claude. When Claude tries one of them, the request falls through to `permission_mode` and `can_use_tool`, which decide whether it goes ahead.

Chidi should not read the list as the set of tools that Claude has, since it removes nothing from the Claude Code toolset. Blocking a specific tool is the job of `disallowed_tools`.